The CAD adapter of the Claude for Manufacturing plugin counts only prismatic features built from a drawing as verified among its create-from-scratch operations. Threads, lofts, sheet metal and anything else are unverified, and the adapter tells Claude to "build it if it works, and say it was not verified." Path A of `rfq-to-quote`, which uses the same calls with dimensions read from text, has not been run.